**Q: Edited my gateway.yaml, nothing changed. Doesn't the Claude apps gateway pick up config changes while it's running?**

It doesn't. The Claude apps gateway reads its YAML configuration file one time, at startup, so edits made afterward have no effect on a process that is already running. The file gets read when you launch the gateway with this command:

```
claude gateway --config /path/to/gateway.yaml
```

To apply your change, start the gateway again with that command so it loads the updated file. Check as well that the path after `--config` points to the copy of `gateway.yaml` you actually edited.